**Does a sandbox verify its own isolation?**

*Curious whether self-hosted Claude Managed Agents on Kubernetes notices a misconfigured network, or whether a leaky sandbox just runs anyway.*

It checks at startup. A sandbox that can connect to an address that should be blocked refuses to start. Whatever `egress.mode` you set, the checks cover the cluster's API Service and cloud metadata services, and `closed` and `gateway` modes add internet and DNS addresses.

There is a gap: the checks can miss cluster DNS access that a network policy grants to all pods. Run the DNS checks in the documentation in your release's archive at install time, and again whenever your policies change.